# Two ways to reach Claude on Google Cloud, and who sets the price

Claude is offered on Google Cloud under two similar names, and the words in parentheses determine whose price list governs. Claude Models on Google Cloud (Anthropic managed) is operated by Anthropic. Claude Models on Google Cloud (Google managed) is partner-operated, so the cloud provider issues the invoice.

The difference shows first in US-only inference. Anthropic's 1.1x multiplier for keeping inference in the United States is charged on the Anthropic managed offering, just as on the first-party Claude API and Claude Platform on AWS. The Google managed offering, like Amazon Bedrock, has independent regional pricing.

Fast mode, the premium option for faster output, splits the same way. Claude Opus 5.6 in fast mode costs $8 per million input tokens and $40 per million output tokens on the Anthropic managed offering, whereas Google Cloud sets fast mode prices on the Google managed one.

Some older models survive on the Google managed offering. Claude Opus 4 and Claude Sonnet 4 are retired except there, and Claude Opus 4.1 is retired except there and on Bedrock. Claude Sonnet 4.5 differs: its exception is Amazon Bedrock's `bedrock-runtime`. Anthropic's list for the Batch API, its asynchronous bulk processing service, still includes these models beside current ones:

| Models | Batch input / output per million tokens |
| --- | --- |
| Opus 5.6, 5.5 | $2 / $10 |
| Opus 5, 4.8, 4.7, 4.6, 4.5 | $2.50 / $12.50 |
| Opus 4.1, 4 | $7.50 / $37.50 |
| Sonnet 5.6, 5.5, 5 | $1 / $5 |
| Sonnet 4.6, 4.5, 4 | $1.50 / $7.50 |

For the Google managed offering, the official prices are those that Google Cloud publishes.